A warehouse-inventory assistant runs in a container where the company's identity provider places a signed token on disk. The developer wants one file that tells the Anthropic SDK how to trade that token for Claude API access.

The fit is a Workload Identity Federation profile: a named configuration file describing the exchange of an identity provider's JWT for a short-lived Anthropic token. He saves it in the SDK's configuration directory as `configs/production.json`:

```json
{
  "version": "1.0",
  "authentication": {
    "type": "oidc_federation",
    "federation_rule_id": "fdrl_...",
    "service_account_id": "svac_...",
    "identity_token": {
      "source": "file",
      "path": "/var/run/secrets/anthropic.com/token"
    }
  },
  "organization_id": "00000000-0000-0000-0000-000000000000",
  "workspace_id": "wrkspc_...",
  "base_url": "https://api.anthropic.com"
}
```

The `authentication` block has type `oidc_federation` and holds the rule to evaluate, its target service account and the token's location. The fields `organization_id`, `workspace_id` and `base_url` sit at the top level beside `version`. He fills in his own IDs and sets `ANTHROPIC_PROFILE=production` to load it.